A tabletop spreadsheet sits open at a wedding-photography studio: the developer is predicting, status code by status code, when the caption tool will resend a Claude call and how long it will pause. The predictions keep missing.

Status codes are not the whole story in the Anthropic TypeScript SDK. Its default is to retry connection errors, timeouts, 408, 409, 429 and 5xx responses up to two times, but two response headers adjust that. When `x-should-retry` is present, its value, `true` or `false`, decides whether the SDK tries again, and it outranks the status. A response with a normally retryable status and `x-should-retry: false` is therefore not retried. The pause between attempts lasts as long as `retry-after` says; otherwise the SDK uses a short exponential backoff, meaning brief waits that grow with each attempt.

The studio needs no hand-written sleep logic for these cases; `maxRetries` configures or disables the retries.